**Recursive `rm` on command substitution output in Claude Code**

In `rm -rf "$(pwd)"`, the target is nothing but the output of another command, so Claude Code has no way to check it ahead of execution. A recursive `rm` of this shape is therefore handled as a critical-path removal, the category for deletions aimed at protected directories like the filesystem root or working directory. To switch off this specific check, launch Claude Code from an environment that sets:

```bash
CLAUDE_CODE_DISABLE_SUBSTITUTION_RM_PROMPT=1
```